**`user-invocable` in Claude Code skills**

`user-invocable` is a boolean frontmatter field in a Claude Code skill's `SKILL.md` file, and its default is `true`. When set to `false`, only Claude can invoke the skill. Claude Code removes it from the `/` menu and does not run it if you type `/name`. The setting is intended for background knowledge that users shouldn't invoke directly.

```yaml
---
name: api-conventions
description: API design patterns for this codebase
user-invocable: false
---
```